`json2csv` is the Node package that converts meeting objects into CSV text in the export example from the usage reporting guide of the Zoom plugin for Claude. The code imports its `Parser` class, creates an instance, and passes it `flatMeetings`, the array of flattened Zoom meetings. The resulting string is saved with `fs.writeFileSync`, and the function `exportMeetingsToCSV` returns the path it wrote to.

```javascript
const { Parser } = require('json2csv');
const fs = require('fs');

const parser = new Parser();
const csv = parser.parse(flatMeetings);

fs.writeFileSync(outputPath, csv);
return outputPath;
```